Hana never exports anything in her shell, because her project's Claude Code settings already point at the company's gateway. She opened agent view (`claude agents`, a research preview for managing background sessions) in that project and dispatched work into a second repository. That session now shows `No LLM gateway`, and its requests fail.

When the gateway came from the settings of the project where agent view was used, the fix is to place it in a file that a respawned session reads. Hana puts `ANTHROPIC_BASE_URL` and its credential in the `env` block of one of two files: `~/.claude/settings.json`, or `.claude/settings.local.json` in the session's own project. She then restarts the session on the gateway:

```bash
claude respawn <id>
```

With the settings in place, she can run this command in her shell from any directory.